**MCP server (for Claude)**

An MCP server is a program that gives Claude tools it can call. Each tool is a function the server offers, such as the `roll_dice` tool in Anthropic's JavaScript quickstart "Build your first MCP server for Claude". The same program goes by two names depending on who is looking at it: the developer who writes it calls it an MCP server, while the people who use Claude see it as a connector.